**Q: What steps does Claude follow with the Data Analyst plugin's `/analyze`?**

The `/analyze` skill in Anthropic's Data Analyst plugin lays out a workflow of six steps for Claude:

1. Understand the question.
2. Gather data.
3. Analyze.
4. Validate before presenting.
5. Present findings.
6. Visualize where helpful.

Validation is the fourth step, so the checks on the results come before anything is shared with the user. Visualization comes last and is conditional: the skill calls for it when a chart would communicate the results more effectively than a table.